**Command channel limits (Zoom Video SDK)**

The Zoom Video SDK command channel, which carries custom data between participants, has three limitations according to the Zoom plugin's Windows example in Anthropic's knowledge-work-plugins repository. The maximum message rate is 60 messages per second. The maximum message size is given as a recommendation of about 1KB. Reliability is best effort, which means that delivery of a command is not guaranteed.